The chief of staff at a growing company is deciding which departments should try Claude first. She wants ready-made starting points, and she worries that generic setups would use the wrong vocabulary for specialists.

On February 24, 2026, Anthropic expanded Cowork's library of pre-built plugin templates so that more knowledge workers could find value in Cowork. Plugins turn Claude into specialized agents for a role or department. The new ones included:

- HR
- Design
- Engineering
- Operations
- Brand voice (by Tribe AI)
- Financial analysis
- Investment banking
- Equity research
- Private equity
- Wealth management

On her concern about vocabulary, Anthropic said each plugin was designed with practitioners in the relevant field, so that workflows, terminology, and outputs reflect how that work actually gets done.